Tunde is wiring a support agent to his company's ticketing, billing and inventory systems, each of which exposes an MCP (Model Context Protocol) server. He also listed a fourth server "for later", and now the request to create the agent is rejected.

The spare entry is the cause. In Claude Managed Agents (beta), the optional `mcp_servers` array of `POST /v1/agents` names the MCP servers the agent connects to, and every one of them must be referenced by an `mcp_toolset` entry in the `tools` array. Unreferenced servers are rejected. Tunde can either delete the fourth server or add an `mcp_toolset` that refers to it by name.

Two more rules govern the array: it holds a maximum of 20 servers, and no two may share a name. The request also needs the header `anthropic-beta: managed-agents-2026-04-01`.